To compare a Claude agent team with no clock, with time pressure, and with a time budget, you make three separate runs, because the conditions cannot be mixed. The Python function that enforces this is `run_team` in the Claude Cookbook notebook on multi-agent latency, published September 18, 2026. Asking for pressure and a budget together raises `ValueError`. The budget is counted in seconds, so any value under 1 is also rejected with `ValueError`. The notebook defaults to `claude-fable-5-1`, and the approach has not been fully tested on Claude Opus 5 and earlier models.

```python
await run_team(question)                              # stock prompts, no clock
await run_team(question, latency_pressure=True)       # clock line plus time-matters sentence
await run_team(question, latency_budget_seconds=600)  # clock line with budget, no sentence
```